The `Classification` class, from Claude Platform's Python example of sorting feedback with structured outputs, inherits from Pydantic's `BaseModel` and declares four typed fields. Two are strings (`category` and `sentiment`), one is a float (`confidence`), and one is a list of strings (`tags`). Structured outputs make Claude's response follow a schema, and this class is that schema.

```python
from pydantic import BaseModel


class Classification(BaseModel):
    category: str
    confidence: float
    tags: list[str]
    sentiment: str
```